`message.parsed_output` is the parsed object on the message that `stream.get_final_message()` returns when `client.messages.stream()` is given a type through `output_format`. In the `anthropic` Python SDK 1.x, the read should come after a check of `message.stop_reason`. Any value other than `"end_turn"` is treated as having no structured output, and the code raises instead of continuing. Here `Order` is a Pydantic model:

```python
with client.messages.stream(..., output_format=Order) as stream:
    message = stream.get_final_message()
if message.stop_reason != "end_turn":
    raise RuntimeError(f"No structured output: {message.stop_reason}")
order = message.parsed_output
```